An online furniture store loads its catalog into a Python dictionary and pastes it into the prompt of a Claude-powered shopping helper. The products haven't changed, but some requests get the discount for repeated input and others don't.

Claude API prompt caching compares the exact bytes of the prompt prefix. Two serializations holding the same data in a different order count as different prefixes. Calling `json.dumps(d)` without `sort_keys=True` can cause this, and so can iterating over a `set` while assembling prompt text.

```python
# Order can vary between requests
catalog_text = json.dumps(d)

# Keys always come out sorted
catalog_text = json.dumps(d, sort_keys=True)
```

For a `set`, the store should put its items in a fixed order before writing them into the prompt. Any code that feeds the cached prefix needs this determinism so the same catalog always renders to the same bytes.